**What an update catches up on after an early Claude Desktop migration**

Updating Claude Desktop repairs only part of what an older release skipped when it migrated a user from a cloud provider to Claude Enterprise. For migrations that ran before 3.1623.0, plugin marketplaces get added after the update, but already migrated sessions and projects gain no folders from it. For migrations on any release earlier than 4.16336.0, the computer writes its migration status file after updating. That status file appears on one condition: the configuration key `importThirdPartyHistoryIntoOrgUUID` must still be deployed.